**Q: Am I right that running the normal test suite in anthropic-sdk-typescript won't hit the live Claude API? And what should I run before pushing?**

You are right. The repository's `CLAUDE.md` contributor guide states that nothing in a default run calls a real endpoint. A test that does call one is skipped unless an environment variable turns it on.

Before you push, run the two scripts that CI runs:

```sh
./scripts/lint
./scripts/test
```

While you are still working, the guide says it is fine to call the tools behind those scripts directly for a quick, targeted check. The scripts themselves are the ones to run ahead of a push, because they match what CI does.